A self-hosted Claude Managed Agents server that runs on the `memory` store backend without a configured server API key creates its own key. It writes that key to a file and reports the file's path in its log. The rule is different for `store.backend: postgres`, where the operator must provide the key, except when `auth.refuse_server_api_key` is set to `true`. The setting for this key is `server.api_key`, which has no default value and maps to the variable `CMA_SERVER__API_KEY`.